# How to test a new Zapier connection in the build-connector skill

Anthropic's Small Business plugin includes a build-connector skill, and its Zapier reference (`use-zapier.md`) tells Claude to test a connection against the business owner's actual use case. The tools named here belong to the Zapier MCP server, which exposes an app's actions for Claude to call.

**1. Get the schema.** Call `inspect_zapier_actions` with the `tool_name` of the chosen read action. This returns the action's exact parameter schema. The reference says to make this call before every execute call and never to guess action names, because the names aren't intuitive and a guess will fail.

**2. Settle any ambiguity.** An owner may supply only partial information, such as a first name or a search term with several close matches. A lookup that returns one result is not proof that it found the right one. Claude is told to enumerate the candidates and let the owner pick.

**3. Run the read and show the data.** Call `execute_zapier_read_action`, put the real data in front of the owner and ask whether it is correct. The reference calls this the only way to confirm that the connection is reading the owner's actual data and that nothing was quietly left unmapped.

**4. Add a gate for writes.** Write actions receive the same scrutiny plus a confirmation gate, since their side effects are real and often irreversible. Claude is to confirm the target whenever there is any doubt. Every write gets an approval gate, regardless of what the owner asked for.